**Q: How do I prompt a follow-up session to reuse its saved notes but still research whatever the notes are missing?**

Give both instructions in one rule: use the notes for what they cover, and read documents for the gaps. The Claude Cookbook's context engineering notebook does this with the Claude API memory tool (`memory_20250818`), which lets Claude keep files in a `/memories` directory across sessions. Its Session 2 prompt asks for a synthesis of eight model organisms and ends with:

```text
Use information from /memories for organisms already covered there; read source documents for any organism not yet captured.
```

In the recorded run that had Session 1's notes on four organisms, the agent viewed the notes file and then read only the Drosophila, zebrafish, naked mole-rat and rhesus reviews. The follow-up session must share the earlier session's storage backend for the notes to be there.